Kwame wants to stop Claude from sending Outlook mail for the engineers who use the desktop app. The marketing team in the same Microsoft Entra tenant works in claude.ai and has Claude send mail daily. He wonders whether his change would reach them.

It would. The remote Microsoft 365 connector for Claude Desktop on 3P and the Microsoft 365 connector in claude.ai share one connector app, **M365 MCP Server for Claude**. Revoking a write scope such as `Mail.Send` for the tenant turns off the matching write actions for remote connector users and for claude.ai users in that tenant alike. The revocation requires the Cloud Application Administrator or Application Administrator role in Microsoft Entra. If Kwame wants to restrict only the engineers' machines, the device-level control is to block the write tools with `toolPolicy` in Claude Desktop managed configuration on those devices.